**A revocation call fails to authenticate and the Console shows nothing**

Finding no entry in your app's **Client authentication history** after a refused revocation is expected in the Claude Platform OAuth beta, because that Claude Console view leaves the revocation endpoint out. You have to inspect the claims of the client assertion (the JWT from your identity provider) on your own. For the token endpoint and the pushed authorization request endpoint, the history does say which check failed. There the failure means a claims check didn't pass or the client ID is unknown. All three endpoints report it as `invalid_client`.